A legal operations manager must brief a busy attorney on a long subpoena and wants only the essentials pulled out.

The subpoena-triage skill in Anthropic's claude-for-legal litigation-legal plugin tells Claude to extract a fixed set of key fields. It records the issuing authority (which court, which agency, or counsel if civil), the issuing party if civil, and the case caption. It lists the document categories sought as a numbered list and, for a deposition, the testimony topics, meaning the Rule 30(b)(6) designations.

For timing, Claude notes the date served, computes the response or objection deadline under the applicable rule, and records the production date by which documents must be produced. It also captures geographic scope (the custodians, locations and systems implicated) and the custodian of record, the person at the company who is the witness or signatory.